**"Did the agent go beyond what we allowed?" Building the answer in Claude Managed Agents**

A product lead asks this about a long session in Claude Managed Agents (beta), and the session is due for deletion afterward. The evidence comes in layers.

*What the server denied or paused.* Read `evaluated_permission` on the session's `agent.tool_use`, `agent.mcp_tool_use`, and `agent.custom_tool_use` events. It shows tool calls that the server denied or paused. Java and PHP spell the field `evaluatedPermission`, while C# and Go spell it `EvaluatedPermission`. If the session is multiagent, list the events of each thread as well.

*What the agent did.* Open the session in the Claude Console session viewer.

*What exceeded the grant.* A long session holds more events than a person can read. An optional offline reviewer handles this: it is a job you run apart from the sessions under review, in which Claude reads the events after they are written and flags behavior beyond what you granted the agent. You don't have to design it from nothing. The security review recipe in the Claude Cookbook, at platform.claude.com/cookbook/managed-agents-cma-agent-security-review, has a review prompt, setup steps, and working code.

*Keeping the evidence.* Before the session is deleted, copy the events that support your answer to your own logs with the events API, and download any files the session produced that you want to keep. Deletion has to wait if the session is still `running`, because a session in that status cannot be deleted.